**Budget planning for next year: if we move to a cheaper claude.ai plan, do we keep MCP tunnels? And is Enterprise a guarantee of having them?**

No on both counts. MCP tunnels in claude.ai, which let members use private Model Context Protocol (MCP) servers as custom connectors, are available only on the Claude Enterprise plan. No other claude.ai plan includes them.

Enterprise isn't a guarantee either. Some compliance configurations rule tunnels out, and the HIPAA configuration is one example. Anthropic also turns the feature on for each organization separately, at a request made through your Anthropic account team. Using the same server from the Messages API or Claude Managed Agents is a different matter: that takes a separate MCP tunnel on Claude Platform.